Backfilling three days of Claude Code history means querying the Claude Code Analytics API for three separate dates, since a call to `/v1/organizations/usage_report/claude_code` covers exactly one day. That day follows UTC and is written year, month, day, as in `2025-09-08`. The mandatory string parameter that receives it is `starting_at`; despite its name, it selects a single day rather than the beginning of a range. When parsing the results, expect a longer form: the records' `date` field holds a complete RFC 3339 timestamp in UTC, so the same day appears as `2025-09-08T00:00:00Z`.